# Design note: a role report for service accounts in a workspace

**Goal.** Produce a table of the service accounts in one workspace and the role each one holds, using the Claude API's beta organization endpoint `GET /v1/organizations/workspaces/{workspace_id}/service_accounts` (List Service Account Workspace Members). The job runs with an `org:admin`-scoped OAuth access token; Admin API keys are not accepted.

**Input shape.** Every row of the report comes from one entry in the response's `data` array. A sample entry with placeholder IDs:

```json
{
  "created_by_actor_id": "created_by_actor_id",
  "implicit": true,
  "service_account_id": "service_account_id",
  "type": "service_account_workspace_member",
  "workspace_id": "workspace_id",
  "workspace_role": "workspace_admin"
}
```

**Columns.** The report shows `service_account_id` and `workspace_role`. No extra lookup is needed for the role, because each entry already includes it, as the value `workspace_admin` does above. `workspace_id`, `created_by_actor_id` and the boolean `implicit` are stored as secondary columns. `type` reads `"service_account_workspace_member"` and is left out of the table.

**Known gaps to print on the report.** Two kinds of membership never reach the table, and readers should be told so:

- The implicit default-workspace membership is excluded from the endpoint's list, so the report cannot be read as proof that an account has no such membership.
- Service accounts that have been archived have their memberships omitted, so the report contains no rows for them.

An account's absence from the table therefore means only that the endpoint returned no entry for it.